`openWorldHint`, a boolean tool annotation in the Model Context Protocol (MCP) specification version 2026-07-28, separates tools that may interact with external entities from tools whose domain of interaction is closed. The specification illustrates it with two tools. A web search tool has an open world, which corresponds to `true`. A memory tool does not have an open world, which corresponds to `false`. The annotation is only a hint to clients.